An engineering team's knowledge assistant draws on text notes, PDF datasheets, custom-structured documents and search hits. The developer wants each footnote to say something useful, such as a page range for a datasheet, but a single generic footnote format loses that detail.

Citations in the Anthropic C# SDK carry a location type that depends on the kind of material cited. Switching on `citation.Value`, for each entry in `TextBlock.Citations`, reveals which type arrived:

| Cited material | Type | Location properties |
|---|---|---|
| Plain text document | `CitationCharLocation` | `StartCharIndex`, `EndCharIndex` |
| PDF | `CitationPageLocation` | `StartPageNumber`, `EndPageNumber` |
| Custom content document | `CitationContentBlockLocation` | `StartBlockIndex`, `EndBlockIndex` |
| search_result block | `CitationsSearchResultLocation` | `Source` |

All four types expose `CitedText`, the passage that Claude's answer cites. The assistant can print that passage every time and follow it with characters, pages, blocks or the result's `Source` value as the type dictates.